**Can `SKILL.md` tell Claude to search the reference files for a metric, or are links the only navigation an Agent Skill gets?**

Search commands work too. An Agent Skill organized by domain, with one file per subject under `reference/`, can add a "Quick search" heading to `SKILL.md` that lists ready-made grep commands for locating specific metrics. A BigQuery data analysis Skill might include this below its dataset links:

````markdown
## Quick search

Find specific metrics using grep:

```bash
grep -i "revenue" reference/finance.md
grep -i "pipeline" reference/sales.md
grep -i "api usage" reference/product.md
```
````

Every command pairs a search term with the domain file that covers it: revenue with finance, pipeline with sales, and API usage with product. The grep lines supplement the links to those files and don't replace them.